**The Zoom Meeting SDK Android API reference captured for the Zoom plugin runs past a thousand pages. Which files are the entry points?**

The Android Reference Map in the Zoom plugin, a partner-built Claude plugin in Anthropic's knowledge-work-plugins repository, lists its "Key API Entry Pages" for this purpose:

- `index.md`
- `annotated.md`
- `classes.md`
- `files.md`
- `hierarchy.md`
- `functions.md` and `functions_*`
- `functions_func_*`
- `functions_vars_*`

Six of these are single files: `index.md`, `annotated.md`, `classes.md`, `files.md`, `hierarchy.md` and `functions.md`. The remaining three names, `functions_*`, `functions_func_*` and `functions_vars_*`, end in an asterisk and are filename patterns. The map's crawl snapshot counts `1003` captured API reference pages in total.